Writing Skills is a plugin listed in the Claude marketplace at claude.com/marketplace/plugins/writing-skills. According to its listing, it provides 16 production writing-style skills for AI agents. The skills are delivered as SKILL.md files, which the listing describes as portable, and they fall into two groups: measurable writing frameworks and character voices.